**Q: After we added `enforceAnthropicSignIn`, Claude Code stopped starting sessions on our cloud provider. Did we miss a step?**

Check whether you set an organization key alongside it. If `enforceAnthropicSignIn` is set with neither `forceLoginOrgUUID` nor `allowedAdminConsoleOrgUUIDs`, no Claude Code session starts on a cloud provider or on a custom base URL. Those two keys are how the computer's managed settings name the organization whose Enterprise Admin Console settings should apply. Know two other limits of `enforceAnthropicSignIn`: it applies only when Claude Code can read the managed settings that set it, and an old Claude Code version without the organization sign-in ignores it. Don't set it on a computer that also runs Claude Desktop on your provider.